# How to keep an account from filling a seat in Claude Approvals

In a Claude Approvals policy file (`.claude/approvals.yml`), a rule's `seats` value states which approvers a pull request needs. A `seats` set pairs a `count` with a `from` list of accounts. Prefixing an item in that list with `"!"` removes those accounts from the set.

## Exclude the authors

A plain `seats: 1` can be met by the author alone. Consider a rule for protected files (files such as `REVIEW.md` that control how reviews work) with `verdict: { claude: comments, seats: 1 }`. Claude withholds its approval from every pull request that changes one of those files, yet the author can still satisfy the seat. To require somebody else, change the seat to:

```yaml
seats: [{ count: 1, from: [humans, "!pr/authors"] }]
```

## Exclude a machine user

A machine user is an agent working under a user account other than `claude`, and it can count the way a person does. Remove it by login:

```yaml
seats: [{ count: 1, from: [humans, "!acme-ci"] }]
```

When the goal is to keep it away from protected files, place this set in a rule whose `paths` name those files and mark the rule `nested: inherit`.

## Know what `"!pr/authors"` leaves open

The item removes the *known* authors: accounts that GitHub names as having written a commit, pushed a commit, or opened the pull request. For a pull request from a fork, Approvals can miss who pushed.

Two kinds of contributor remain able to approve:

1. A person who appears only in a `Co-authored-by` line.
2. A person whose agent, running under a different account, wrote and pushed the commits and opened the pull request.